Everything at a property-maintenance company goes through Amazon Bedrock, including the assistant that helps technicians diagnose boiler faults over long back-and-forth chats. Its developer wants early messages boiled down while the reasoning from recent replies still counts, and had pencilled in Claude Sonnet 5.6.

The matching feature is compaction and preserved thinking: the API writes the summary, and thinking blocks in the turns kept after it can stay valid. On Amazon Bedrock it is in beta through the Messages API for just four models: Claude Fable 5.1, Claude Opus 5.5, Claude Sonnet 5.5 and Claude Haiku 5.5. Claude Sonnet 5.6 is not among them, so the developer picks from those four and sends the `compact-2026-09-04` beta header.

Choosing Claude Sonnet 5.5 or Claude Haiku 5.5 brings one limit: `block_binding`, the setting that governs thinking blocks failing their check, works there only with `thinking: {"type": "adaptive"}`.